**Q: First time here! What do I actually do to get one of the Claude Quickstarts projects running?**

Every project in Anthropic's claude-quickstarts repository comes with its own README and setup instructions, so check those for the quickstart you picked. Generally, the steps are these:

1. Clone the repository.
2. Navigate to the specific quickstart directory.
3. Install the required dependencies.
4. Set up your Claude API key as an environment variable.
5. Run the quickstart application.

If you don't have a Claude API key yet, you can sign up for free at console.anthropic.com.